DeepResearch Bench II and DRACO give different pictures of how effort, the Claude parameter for thinking, tool calling, and self-verification, affects research tasks. On DeepResearch Bench II, Claude Fable 5.2 scored 3.3 points higher at `high` ($4.82 USD per task) than at `low` ($1.49 USD), for 3.2 times the cost, and `medium` was not measurably better than `low`. On DRACO, Claude Opus 5.5 scored 13.3 points lower at `low` than at `medium`. The models and benchmarks differ, so the results show that the answer varies, not why. Measure the model you ship.